**Q: I'm new to private equity and I have my first expert call coming up. Is there a slash command in Anthropic's financial-services repo that helps with getting ready for that kind of thing?**

Yes. The private-equity vertical plugin in Anthropic's GitHub repository anthropics/financial-services includes `/dd-prep`, described as "Prep for a diligence meeting or expert call". A vertical plugin is a bundle of skills, slash commands, and data connectors for one financial-services area. The command's file, `plugins/vertical-plugins/private-equity/commands/dd-prep.md`, declares two arguments in its header:

```yaml
description: Prep for a diligence meeting or expert call
argument-hint: "[company name] [meeting type]"
```

So you give the company name first and the meeting type second, which in your case is an expert call. The repository's README says nothing in it is investment, legal, tax, or accounting advice, and you are responsible for verifying outputs.